`read:members` and `write:members` are Enterprise Admin API key scopes for user management in the Admin API. With `read:members`, a key lists and looks up members and invites, and it reads roles along with their permissions. With `write:members`, a key changes member roles, removes members, creates and withdraws invites, and signs members out everywhere. The sign-out capability is in beta.